**Which Claude setup came out quickest for a chat agent in Anthropic's testing?**

The Claude latency optimization cookbook (November 2, 2026) picked Opus 5.5 at low effort with fast mode, plus two agent loop changes: prefetch, which saves the agent its first lookup, and bigger pages. On the cookbook's 154-task eval, that setting had a p50 (median) time to last token of 2.3 seconds, meaning the wait for the complete final response. It scored 96.9% accuracy against a 95% quality bar and cost about $0.056 per task.

Those figures describe one agent on one eval. Latency on the Claude API changes with service conditions, so results like these may not replicate from run to run.